A podcast production service written in Java asks Claude for show notes and displays the text as it comes, using background callbacks. Afterward it needs the entire reply as one object for the episode record, but each callback sees just a single piece.

For asynchronous streams in the Anthropic Java SDK, put a `MessageAccumulator` inside the `subscribe()` call. This helper records events and assembles a `Message` similar to a non-streaming result. The call to `accumulate(event)` can be chained straight into `contentBlockDelta()`, so one lambda both records the event and prints any new text.

```java
MessageAccumulator messageAccumulator = MessageAccumulator.create();

client.async().messages()
    .createStreaming(createParams)
    .subscribe(event -> messageAccumulator.accumulate(event).contentBlockDelta().stream()
        .flatMap(deltaEvent -> deltaEvent.delta().text().stream())
        .forEach(textDelta -> IO.print(textDelta.text())))
    .onCompleteFuture()
    .join();

Message message = messageAccumulator.message();
```

`onCompleteFuture().join()` waits for the stream to end, and `message()` is called after that. `createParams` is the `MessageCreateParams` request; the `IO` output is JDK 25 style.